**Recording Download Pipeline (Zoom plugin use case)**

The Recording Download Pipeline is a use case inside the `general` skill of the partner-built Zoom plugin for Claude, kept in the GitHub repository anthropics/knowledge-work-plugins. It describes how to download Zoom Meeting cloud recordings automatically into storage that you own, such as S3, GCS (Google Cloud Storage) or Azure Blob, using webhooks together with the Zoom REST API. The document names three reasons for building such a pipeline: compliance, cost management, and integration with existing media workflows.